**Get IP Allowlist (Claude API, beta)**

Get IP Allowlist is a beta endpoint of the Claude API that reads an organization's IP allowlist, its list of IP ranges. It is called with the `GET` method:

```
GET /v1/organizations/ip_allowlist
```

The call retrieves two things: the allowlist itself and whether that list is enforced. Writing a new list is a separate operation, Replace IP Allowlist, which uses `POST` on the same path.